**Briefing: the Borders plugin in the Claude marketplace**

Borders is a plugin about wait times at borders and airports. It appears among the plugins in the Claude marketplace on claude.com, at https://claude.com/marketplace/plugins/borders.

*Maker and label.* The listing credits the plugin to system operator, which is the maker's name as written there, in lowercase. It also carries the label "Anthropic verified". These are two separate details: system operator made Borders, and "Anthropic verified" is a mark shown on its marketplace entry.

*Stated purpose.* The listing describes Borders in one line: "Border and airport waits now, the usual week, when to leave and which crossing to take." That line names four things that the plugin offers:

1. It gives the current wait times at borders and airports.
2. It shows the waits in a usual week.
3. It indicates when to leave.
4. It indicates which crossing to take.

The first two items are information about waits, one for the present moment and one for an ordinary week. The last two concern a traveler's choices, one about timing and one about route. All four are claims made in the plugin's marketplace description.